**I'm adding a CI check for our beta compaction flow. What sequence of calls actually exercises the kept thinking?**

Run these steps against the Claude API:

1. Hold a short conversation with thinking on.
2. Compact the older turns, leaving out at least one turn that contains a thinking block. That is your kept turn.
3. Send a request ordered as compaction block, kept turn, new `user` message, with `thinking.block_binding.prefix_mismatch_behavior` set to `"error"`.
4. Pass on a 200 with empty `input_transformations`. Fail on a 400 saying the block is bound to a different conversation.

Use one model that runs the prefix check, such as Claude Fable 5.1, for every step, because a model that can't read a thinking block drops it with no error. Send both `compact-2026-09-04` and `thinking-binding-controls-2026-08-01` beta headers.